**Reporting findings versus reporting doubt in `/summarize`**

The `/summarize` slash command in the research-agent demo (Anthropic's GitHub repository anthropics/claude-agent-sdk-demos) has Claude build a six-part summary from saved research notes. Executive Overview and Key Insights come first and are the short parts. Four longer-reaching parts follow: Detailed Findings by Topic, Contradictions and Uncertainties, Knowledge Gaps, and Source Quality Assessment. All four concern evidence, but each answers a different question.

| Part | Question it answers | Required content |
|---|---|---|
| Detailed Findings by Topic | What does each note say? | For each research note, the topic or subtopic, main findings and key sources used |
| Contradictions and Uncertainties | What is disputed or unconfirmed? | Areas where sources disagreed, information that couldn't be verified, topics needing more research |
| Knowledge Gaps | What is missing? | Questions that couldn't be answered, areas with limited information, recommended follow-up research |
| Source Quality Assessment | How dependable is the evidence? | Most reliable sources found, any questionable sources, overall confidence level |

Sources show up in two of these parts with different roles. Detailed Findings by Topic records which ones a note relied on, while Source Quality Assessment judges them, naming the strongest and flagging doubtful ones.

The two middle rows are the easiest to confuse. A claim on which two sources conflict, or one that couldn't be verified, belongs under Contradictions and Uncertainties. A question left without an answer belongs under Knowledge Gaps. Both parts point toward further work, the first by listing topics that need more research and the second by recommending follow-up research.